**Q: My agent UI used to show the model's running commentary between tool calls on Claude Opus 5. On Claude Fable 5.2 it's gone quiet. Where did it go?**

It moved to a different block type. Claude Opus 5 returns that narration as `text` blocks, while Claude Fable 5.2 returns it as progress-update `thinking` blocks, with at most one ahead of each tool call.

To display it, set `thinking.display` in the Messages API request. The value `"updates"`, which is in beta, delivers the progress updates as text and keeps the reasoning hidden. The value `"summarized"` delivers both. Then change your interface to render the non-empty `thinking` blocks that appear between `tool_use` blocks.